The sysVI reference of the scvi-tools skill (bio-research plugin, `anthropics/knowledge-work-plugins`) has a troubleshooting table with two entries about mismatched input datasets. It attributes having few common genes to different platforms and gives gene name mapping as the solution. It attributes one system (one technology or study) dominating the integration to unbalanced dataset sizes, and its solution is to subsample the larger dataset.